An orchestra's administration has custom roles in Claude Enterprise for librarians, stage crew and fundraisers. Its one developer tests permissions by borrowing a colleague from each group and asking what a particular connected tool lets them do.

One request to the Admin API's Connectors API replaces that routine. It returns what each custom role allows on a single connector. RBAC in the path stands for role-based access control.

```http
GET /v1/organizations/connectors/{connector_id}/rbac_roles
anthropic-beta: ce-connectors-2026-09-16
```

`{connector_id}` is the connector's `id`; `GET /v1/organizations/connectors` lists the organization's connectors. The call can be made with a Compliance Access Key holding `read:compliance_org_data`, as long as the Compliance API is on. This API is a beta for Claude Enterprise organizations, isn't offered to organizations with HIPAA readiness enabled, and returns 404 Not Found when the beta header is missing.